# Four assumptions about running structured outputs, corrected

Structured outputs make Claude's JSON follow a developer's JSON Schema, either as JSON outputs or through strict tool use (`strict: true` on a tool).

**"It only runs on Anthropic's own API."** The feature is stable on seven platforms: the Claude API, Amazon Bedrock, Amazon Bedrock (bedrock-runtime), Claude Platform on AWS, Microsoft Foundry, and Claude Models on Google Cloud in both its Anthropic-managed and Google-managed forms.

**"It needs an Opus or Sonnet model."** Three other families are supported. Haiku offers `claude-haiku-5-5` and `claude-haiku-4-5-20251001`. Fable offers `claude-fable-5-2`, `claude-fable-5-1` and `claude-fable-5`. Mythos offers `claude-mythos-5-2`, `claude-mythos-5-1`, `claude-mythos-5` and `claude-mythos-preview`. Some rules and limits differ on Claude 5.5 and earlier models.

**"Zero data retention means nothing from the request is kept."** Eligibility for zero data retention is qualified. Prompts are not stored, and neither are Claude's outputs. The JSON schema is the exception: it is cached for up to 24 hours, counted from its last use. Restrictions apply to Covered Models. Strict tool use falls under the same terms because it uses the same grammar pipeline.

**"A request that succeeds proves the whole schema is enforced."** Most unsupported features do fail visibly, with a 400 error that includes details. A few keywords are accepted and ignored, however. In the fragment below, `maxLength` causes no error and sets no limit, so the application has to measure the string itself. `minLength` behaves the same way.

```json
"caption": { "type": "string", "maxLength": 120 }
```